Hana runs model comparisons for a small publishing startup. A teammate has asked her to add two newer Claude models to her Python evaluation script, and she wants to know which SDK release first included them, because her lockfile holds the Anthropic Python SDK at 2.6.0.

The two model identifiers are `claude-fable-5-2` and `claude-mythos-5-2`. The Anthropic Python SDK added both in version 2.7.0, released on 2026-11-09. Version 2.6.0 came out on 2026-11-05, before they were added. Hana should update the lockfile to 2.7.0 or later and write the identifiers exactly as shown, with hyphens between the version digits:

```python
models = ["claude-fable-5-2", "claude-mythos-5-2"]
```